Rasheed runs a two-person software shop and does most of his coding in Claude Code. A client wants a tool with an interactive interface that people can work in, and Rasheed would like ready-made help for building that kind of thing. He also wants to know how the add-on is labelled before he installs anything.

The Claude marketplace lists a plugin called MCP Apps that fits his goal. Its listing describes it as a "Claude Code skill for building MCP Apps with interactive UIs," where UI means user interface. That matches both the tool he already uses and the result he is after. The listing also carries the label "Anthropic verified," which answers his second question. Rasheed can find the plugin at claude.com/marketplace/plugins/mcp-apps, where the page offers an install option.